Lifespan management is the FastMCP technique for initializing resources that persist across requests, according to the Python guide in Anthropic's mcp-builder skill (anthropics/skills repository). A function decorated with `@asynccontextmanager` from `contextlib` sets up items such as a database connection and config, yields them as a dict, and cleans up after the `yield` on shutdown. It is registered through the `lifespan` argument of `FastMCP`, the official MCP Python SDK's high-level framework.

```python
from contextlib import asynccontextmanager

@asynccontextmanager
async def app_lifespan():
    db = await connect_to_database()
    config = load_configuration()
    yield {"db": db, "config": config}
    await db.close()

mcp = FastMCP("example_mcp", lifespan=app_lifespan)
```